**Q: What happens if we accidentally route a customer's calls through our general workspace? I'm hoping they just get rejected.**

They go through. On Claude Platform, a workspace that isn't linked to the customer still accepts their requests, even when you've set up Enterprise Frontier Safeguards (EFS) with that customer's own bucket. The unlinked workspace then applies its own encryption key, its own bucket, and its own retention settings to the customer's data.

Since acceptance doesn't show that the routing is right, check which workspace your code uses for each customer. Send their requests through the workspace linked to their user profile, and include their user profile ID on every request.